An Owner of a rehabilitation provider's Claude Enterprise organization plans to keep patient data safe by never switching on anything that the health data agreement leaves out. She expects that staff then can't reach such features at all.

The plan has a gap. With the HIPAA configuration applied to Claude Code (local mode) and Cowork (local mode), some features that Anthropic's Business Associate Agreement (BAA) doesn't cover are available without any action from an Owner. The Claude Code extensions for VS Code and JetBrains are examples, and so are local MCP servers. Members can start using them even though she enabled nothing. What she should do as an Owner is go through Anthropic's BAA tables for Claude Code and Cowork, collect every feature marked both Available and Not covered, and tell members to keep protected health information (PHI) out of each one.